After splitting test and production code paths, a wedding-planning software team wants to give one venue chain a new identity on Claude Platform, swap the ID in its config, and record the chain's qualified status afterward. The last two steps have to be reversed.

That identity is a user profile, and the status is the zero data retention (ZDR) eligibility mark. When a profile is replaced, the new one must be marked before its ID goes out on requests. Marking means calling `POST /v1/user_profiles/{id}` with `efs_edc_20261119` set in `policy_attestations` and the `platform-efs-attestation-2026-11-05` beta in the `anthropic-beta` header.

Replacement should also be rare. An end customer's profile shouldn't change at all, and if the team truly needs to change it, that shouldn't happen more than once in any 30-day period.